Artists, makers and independent shops that sell on Big Cartel and want their product pages to convert better are the audience for one skill in a Claude marketplace plugin. It addresses accurate product copy along with stock, price, sizing, variants and photos. That skill is improve-big-cartel-product-pages, found in BigCartel Sales & CRO Skills - Automations.app.